Registering for A2P 10DLC and toll-free messaging, verifying users with an OTP (one-time passcode), and building a voice AI agent are all Twilio tasks that a person can ask about inside Claude or Claude Code. So are making and receiving calls, and sending over any of four channels: SMS, WhatsApp, RCS and Twilio Email. These example questions come from the Claude marketplace listing for the Twilio plugin, which works from Twilio's docs and API specs.